While wiring a calendar service into a clinic's scheduling chatbot partway through a chat, a developer looks for the spot in the appended message where the server address and access token belong. There is none.

On the Claude Messages API, adding an MCP connector server mid-conversation (beta) splits the information in two. The `tool_addition` block, sent in a `role: "system"` message, identifies the server only by name, and never carries a URL or token:

```json
{ "type": "mcp_toolset", "mcp_server_name": "calendar" }
```

Connection details remain in the request's `mcp_servers` list:

```json
{
  "type": "url",
  "url": "https://mcp.example.com/calendar",
  "name": "calendar",
  "authorization_token": "YOUR_TOKEN"
}
```

Here the first object is the block's `definition`, and its `mcp_server_name` names the `calendar` entry. The request sends `inline-tools-2026-09-15` plus one of `mcp-client-2026-09-15` or `mcp-client-2026-11-21`, whichever the platform accepts.